A permission policy in Claude Managed Agents (beta) can require that a tool call be confirmed. Whether the call targets an agent tool, a tool on an MCP server or a custom tool, the decision travels the same way, and one event type expresses both approval and denial. That event is `user.tool_confirmation`, which belongs to the user events.